**Q: Setting aside routers and avatars, what other tools come with Runway Dev for Claude? I mostly want to look up models, tasks and my balance.**

Seven more tools ship with the Runway Dev plugin in the Claude marketplace, and they cover what you describe: `list_models`, `list_projects`, `get_task`, `get_task_routing`, `get_credit_balance`, `get_workflows_setup_guide` and `whoami`.

For your three interests, `list_models` concerns models, `get_task` and `get_task_routing` concern tasks, and `get_credit_balance` concerns your balance. They line up with what the plugin's MCP connection to your Runway Dev account lets a coding agent do: inspect the models your project can use along with their input limits and prices, inspect recorded task-routing decisions, and read available task error details. You need a Runway Dev account to access project resources, and media generation itself runs through the Runway API in your application.